Reusing one set of grading criteria across many sessions is the reason to upload it through the Files API and refer to it by ID, as in `{"type": "file", "file_id": rubric.id}`, where `rubric` is the upload result in the Python SDK. The alternative is to send the markdown inline as `{"type": "text", "content": RUBRIC}`, with `RUBRIC` holding the text. Either object is a valid value for the `rubric` field of `user.define_outcome`, the event that defines an outcome in Claude Managed Agents (beta).